Customers of a hardware chain describe a broken part in words, and a Claude API tool names the replacement. One quicker setup scores just above the accuracy threshold, by less than two identical runs of today's setup differ. The developer's spreadsheet has only "pass" and "fail" columns.

A measured latency search, in which many latency changes are compared on an eval, allows a third outcome. A configuration (one combination of model, effort and thinking) can clear the quality bar, miss it, or be undecided. Noise is the gap between two side-by-side runs of the current setup. A point estimate within the noise of the bar gets another pass before any verdict, whether it landed slightly above or slightly below. If the quicker setup is still inside the noise after that pass, the report lists it as undecided.